The `transporter` entry in `requestOptions` selects the HTTP client for a call in the Claude PHP SDK. When reopening a Managed Agents session event stream with `streamStream()`, set it to a Guzzle client built with `['stream' => true]`. PHP's default buffered PSR-18 client never returns for this open-ended stream. Calls other than `streamStream()` keep the default client.

```php
$streamingClient = new GuzzleHttp\Client(['stream' => true]);

$stream = $client->beta->sessions->events->streamStream(
    $session->id,
    requestOptions: ['transporter' => $streamingClient],
);
```